Dmitri analyzes a very large legacy codebase through his employer's gateway. He knows the model behind the name `my-gateway-opus` can hold a million tokens, yet Claude Code warns that it doesn't recognize the ID and assumes a different size.

Claude Code accepts a suffix for this case. Appending `[1m]` to the ID, wherever the model is set, declares a 1M context window. On the command line it looks like this:

```bash
claude --model 'my-gateway-opus[1m]'
```

Once Claude Code uses the window Dmitri gave it, the unrecognized-model warning no longer shows when he starts a session on that ID. One exception applies: if he has turned off 1M context, the suffix changes nothing, and the session gets an identical window with or without `[1m]`.